Whenever he trims the prompt of his recipe-planning assistant, a solo developer pastes the text into a word processor and compares word counts. That misses the tool schemas entirely and is not measured in tokens.

The Claude API counts a request's input directly. In the Python SDK, `client.messages.count_tokens` accepts the same model, system prompt, tools and messages, and `.input_tokens` gives the size. Here `MODEL`, `TOOLS` and the two prompts are his own variables:

```python
import anthropic
client = anthropic.Anthropic()
msgs = [{"role": "user", "content": "Plan three dinners."}]

before = client.messages.count_tokens(
    model=MODEL, system=OLD_PROMPT, tools=TOOLS, messages=msgs
)
after = client.messages.count_tokens(
    model=MODEL, system=NEW_PROMPT, tools=TOOLS, messages=msgs
)
print(before.input_tokens - after.input_tokens, "tokens saved")
```

Running it after each trimming step shows what that step removed. One exception applies: `count_tokens` rejects server tools such as the tool search tool.